Priya maintains a tutoring app where many students chat with an agent built on the Python Agent SDK. One student's large upload triggered `CLIJSONDecodeError`, the error for a Claude Code message longer than `max_buffer_size`. She wonders whether she can simply reopen the latest conversation.

That shortcut doesn't fit her app. An app serving several users should keep each user's session ID, `data["session_id"]` from the init `SystemMessage`, and pass it as `resume` along with a larger `max_buffer_size`. For a user whose ID wasn't kept, she starts a new session.

The shortcut suits an app that runs one conversation at a time and didn't keep the ID. It resumes the most recent session in the working directory:

```python
options = ClaudeAgentOptions(
    max_buffer_size=64 * 1024 * 1024,
    continue_conversation=True,
)
```

Either way, an open `ClaudeSDKClient` needs `disconnect()` first.